After a warehouse fire and the shutdown of a business line, the owner of a distribution company asks his accountant whether the fire loss can be labeled "extraordinary" and where the closed business belongs on the annual report.

The accountant checks the financial-statements skill in Anthropic's finance plugin, which lists income statement presentation requirements under ASC 220 / IAS 1. The skill states that extraordinary items are prohibited under both US GAAP and IFRS, which rules out that label. Discontinued operations are presented separately, net of tax.

The same list says to present all items of income and expense recognized in the period, to present operating and non-operating items separately, and to show income tax expense as a separate line. The skill does not provide financial advice, and it says qualified financial professionals should review statements before they are used in reporting or filings.